**Q: `applyFlagSettings` vs `updateSettings` in the TypeScript Agent SDK: which one survives into the next session?**

`updateSettings(source, settings)` is the persistent one. It writes a single allowlisted key to a file, either the project's local settings file (`source` is `'localSettings'`) or your user settings file (`'userSettings'`), so later sessions get the value. It needs TypeScript SDK v0.3.257 or later, the release that bundles Claude Code v2.1.257.

`applyFlagSettings(settings)` works on the running session instead. It merges the settings you pass into that session's flag settings layer at runtime, and it is only available in streaming input mode.

```typescript
// q is the Query object returned by query()
await q.applyFlagSettings({ effortLevel: "high" });
```

Both are methods of the `Query` object.